# How to add a new workspace to a key whose policy lists workspaces (Claude Platform on AWS)

Suppose your organization on Claude Platform on AWS already uses a customer-managed encryption key (CMEK) in AWS KMS, and its key policy lists the workspaces allowed to use it. You want a new workspace under the same key. The order of steps matters, because a policy can't list a workspace that doesn't exist yet, so selecting the key during workspace creation leads to a failed attach.

1. **Confirm that the key fits the workspace.** It has to be enabled and single-Region. It also has to be in the same AWS account as the workspace and in the same region.
2. **Create the workspace with no key selected.** Once it exists, it can be named in a policy.
3. **Edit the key policy.** Add the new workspace to each list of workspaces in the policy, not just the first one you find.
4. **Check your own access.** The principal you are signed in as needs `kms:DescribeKey`, `kms:Encrypt`, and `kms:Decrypt` on the key. All three are required.
5. **Attach the key to the workspace.**

Step 5 is the first real test of everything before it. Claude Platform on AWS has no **Verify** step, so a wrong region, an incomplete list or a missing permission only shows up when you attach the key. If the attach fails, go back through steps 1, 3 and 4, correct what is wrong, and click **Save** again.